A video-captioning studio tool wants to cover the cost of its short onboarding demo while clients pay for their real jobs. The developer assumes that once a client is linked, all of that client's Claude requests go on one bill.

Linked billing (Claude Platform OAuth, beta) lets you pick the payer request by request. For client jobs, send `billing_policy` as `{"type": "billing_policy", "bill_to": "user_profile"}` with the `user-profiles-billing-2026-10-01` beta header. For the demo, omit `billing_policy`, or set `bill_to` to `"self"` and include the beta header. Both kinds of request name the client's user profile in the `anthropic-user-profile-id` header.

One exception applies. If Anthropic has limited your organization to billing customers, you must bill the customer, and the Claude API refuses self-paid requests with `linked_billing_required`.